Shipping on the same day as a new Anthropic model is the practice of a company that Anthropic brings in on early research previews, where it builds against what is coming. As told on Anthropic's Problem Solvers page, this partnership grew out of a decision in early 2024 to adopt Claude for its coding capabilities. The company that made the decision is Replit.